The comps-analysis skill in the market-researcher plugin of Anthropic's financial-services GitHub repository lists optional valuation metrics for Claude to choose by context. FCF (free cash flow) Yield suits cash-focused analysis, PEG Ratio suits growth companies, and Price/Book suits asset-heavy businesses. ROE/ROA (return on equity and on assets) serves profitability comparison, Revenue/EBITDA CAGR (compound annual growth rate) serves trend analysis, Asset Turnover (Revenue/Assets) measures operational efficiency, and Debt/Equity supports capital structure analysis. The skill's key principle is to include 3-5 core multiples that matter for the industry, not every possible metric.